**A 404 on a Managed Agents flagged message**

A 404 error can come back when you read a flagged message from a Claude Managed Agents session on Claude Platform, because some of those messages return that error in the beta Safety Cases API. The session's ID then comes from another place: go to the workspace's Case bucket and open the Transcript file. For session messages that do read successfully, use the same method you'd apply to a Transcript file and get the ID from `details.content`.